A console line such as `Claude called get_weather` shows what happened while the Claude API's PHP SDK ran tools through its beta tool runner. Every message the runner yields has a `content` list in which text and tool calls can appear together, so the loop inspects each block. Text is printed from `$block->text` on a `BetaTextBlock`, and the tool's name comes from `$block->name` on a `BetaToolUseBlock`; import the two from `Anthropic\Beta\Messages`.

```php
use Anthropic\Beta\Messages\BetaTextBlock;
use Anthropic\Beta\Messages\BetaToolUseBlock;

// $runner comes from $client->beta->messages->toolRunner(...)
foreach ($runner as $message) {
    foreach ($message->content as $block) {
        if ($block instanceof BetaToolUseBlock) {
            echo "Claude called {$block->name}\n";
        } elseif ($block instanceof BetaTextBlock) {
            echo $block->text, "\n";
        }
    }
}
```